**We reuse one generic bug-fixing goal in Claude Managed Agents and attach a different report each time. What order do the events go in?**

Put the message first and the outcome second, both in the same `initial_events` array. Normally `user.define_outcome`, the event carrying a task and its rubric, needs no accompanying message. Wording like "fixes the reported bug" is the exception, because the agent also needs the report itself. In Python, where `bug_report_message` is a `user.message` event holding the report:

```python
session = client.beta.sessions.create(
    agent=AGENT_ID,
    environment_id=ENVIRONMENT_ID,
    initial_events=[
        bug_report_message,
        {
            "type": "user.define_outcome",
            "description": "fixes the reported bug",
            "rubric": {"type": "text", "content": RUBRIC_MD},
        },
    ],
)
```